**Q: A friend told me Invezgo is purely for price and broker watching, with nothing on company financials or dividends. True?**

Your friend is mistaken. The Invezgo connector for Claude has a fundamentals category for companies listed on the Indonesia Stock Exchange (IDX). As its Claude marketplace listing describes it, the category holds financial statements, key statistics and ratios, and company profiles. Dividends are covered through a corporate action calendar, which also tracks rights issues and stock splits. IDX disclosures and news complete the set. Price charts and broker data are there as well, but they sit beside these fundamentals.